`list`, on the Python SDK's Claude Tag Bundle credentials resource, returns a paginated list with the newest credential first. It includes credentials that people added outside the API, for example in claude.ai, which makes it useful for audits and for finding a credential's ID. Iterating over the result fetches more pages as needed. The call belongs to the Claude Tag API, a beta for Claude Enterprise organizations only.

```python
credentials = client.beta.organization.claude_tag.bundles.credentials.list(
    "capp_011CZkZjLP1cWxj5EtMmdgbq"
)

for credential in credentials:
    print(credential.id, credential.display_name)
```